A bakery owner named Samir has a published site and a nephew, a programming student, who asks a pointed question: when Claude changes the menu page or handles a photo of the new pastries, what is it able to do with the project's files?

The site was built with Macaly Cloud, a plugin in the Claude marketplace, and its listing names the tools that Claude gets. Seven of its 20 tools deal with files and media:

```
list_files
read_file
write_file
edit_file
upload_file
delete_file
list_media
```

Going by the names, the set covers listing, reading, writing, editing, uploading and deleting files, with a separate tool for listing media. Samir himself need only describe the change, since Macaly Cloud lets users come back and update an existing project through Claude.